A small or mid-sized nonprofit often has neither the money for enterprise prospecting tools nor the staff to operate them, and a list of thousands of possible funders is more than a small team can evaluate. Cutting such a list to the handful of funders worth approaching is the purpose of Kindora, which Justin Steele co-founded. The company uses Claude to judge how well each funder fits a nonprofit, applying the kind of assessment a program officer would make.